**Why don't my thread costs add up to the session cost in Claude Managed Agents?**

*I summed `list_cost` across every thread in a multiagent session and got a different number from the session's `list_cost`. Which one is wrong?*

Neither is wrong, but the two are not meant to match. In Managed Agents, per-thread costs do not sum to the session total, for two reasons. First, the session figure additionally includes session running time. Second, every figure is rounded independently, so the rounded thread values can drift from the rounded session value.

Trust the session-level number, because it is the authoritative one. You can read it from the `session.usage` event or from the `usage` field on the session object. Drop any reconciliation check that expects the thread sum to equal the session total.